Priya maintains a backend service for a logistics company and spends nearly her whole day at the command line. When she wants help from Claude, she copies a function into a browser chat, waits for an answer, and pastes the result back into her shell. She repeats the trip when she wants a second opinion before a release.

Claude Code fits how she already works. Anthropic's Claude Help Center describes it in one line: "Use Claude in your terminal to write, review, and ship code." That description covers the three stages Priya keeps leaving her terminal for, which are producing the code, checking it, and getting it out the door. She can move that work to Claude Code and keep Claude in the terminal alongside her other tools.